An alert rule at a competitor-pricing tracker is meant to page the on-call engineer if the agent opens more than 200 web pages in one session. It has never fired, even on days when the Claude Managed Agents session clearly read many product pages.

The rule watches `web_fetch_requests` in the `server_tool_use` counts of the `session.usage` event. Web fetch is not metered in Managed Agents, so that number is informational and currently always 0. A zero there says nothing about how many pages were fetched, and a threshold on it cannot trigger.

The other count in `server_tool_use` is `web_search_requests`, which suits an alert about search volume. If the real worry is runaway spending, a session budget fits better, because the platform checks it before each model request. Its amount is in cents, so "500" is $5.